**Which part of my Claude Code plugin is the expensive one? The table has two columns and I don't know which to read.**

The per-component table in `claude plugin details` gives each skill, agent or command one row with two estimates:

```text
  component       always-on  on-invoke
  format-code           ~40        ~30
  lint-fix              ~50        ~30
  style-reviewer        ~40        ~40
  format-all           < 20        ~30
```

The always-on column is the component's share of what the plugin adds to every session where it is enabled. The on-invoke column is the component's body, which loads only when that component runs, and it is paid each time a skill or agent fires. To find what contributes most to every session, read the always-on column. In this example that is `lint-fix`, at about 50 tokens.